**Q: My colleague says the Claude clinical trial skill only produces text and skips the numbers entirely, so there's nothing on sample size. Is she right?**

She's mistaken on that point. The Clinical Trial Protocol Draft Generation demo skill for Claude includes a calculation step: it uses a statistically significant sample size calculator to determine the treatment arm. That step sits alongside its search of FDA guidances and its review of OpenFDA and ClinicalTrials.gov, all in service of an initial phase 2 or phase 3 protocol draft for a new medical device or investigational drug. Keep in mind that this is a sample skill meant to be customized, and look through its README.md file before using it.